`service-quality.md` is a Meeting SDK for Windows example in the Zoom plugin, which sits at `partner-built/zoom-plugin` in Anthropic's knowledge-work-plugins GitHub repository. Titled "Service Quality Monitoring", it shows in C++ how an app can watch the quality of video, audio and screen sharing while a meeting is running. The aim is to detect network issues and to notify users when conditions are unstable. The approach it describes works with both Default UI and Custom UI. Its full path is:

```
partner-built/zoom-plugin/skills/meeting-sdk/windows/examples/service-quality.md
```